The beta header `experimental-claude-tag-2026-10-21`, which belongs to the Claude Tag API, never needs to appear in your Terraform files. The `anthropics/anthropic` provider sends it for you. Everything else about the API still holds during a Terraform run, including the values that settings accept, the rate limits and the error codes. The API is in beta and limited to Claude Enterprise organizations.